**One check, two ways to start it**

To have Anthropic verify a customer-owned storage bucket for Enterprise Frontier Safeguards (beta), you can work from a script or from the Claude Console, and both routes issue an identical request. A script uses the Admin API to activate the External Storage (Anthropic's record of the bucket), which in the Python SDK is `client.beta.organization.external_storage.activate("estrg_01SDCCSbTxrXDpWc1phhtcfK")`. Someone working in the Console triggers that same activation by clicking the button labeled **Test setup**.